Low-risk studies, short ones, and small ones with internal monitoring can run without a data and safety monitoring board (DSMB). In that case the medical monitor or sponsor monitors internally, safety is reviewed periodically, and the institutional review board looks at the study at continuing review. A board is needed, by contrast, for vulnerable populations, serious toxicities, mortality/morbidity endpoints that make a study high-risk, large multi-site trials, blinded trials with interim analyses, and NIH-funded work (risk-based). These criteria are the DSMB/SMC guidance in Section 10.6 of Anthropic's clinical-trial-protocol skill.